"Transports and communication" is a five-lesson section of "Model Context Protocol: Advanced Topics", a course on Claude Academy about the Model Context Protocol (MCP). It opens with "JSON message types" and continues with "The STDIO transport". The remaining three lessons are "The StreamableHTTP transport", "StreamableHTTP in depth" and "State and the StreamableHTTP transport". In the course outline, this section comes after "Core MCP features" and before the assessment.